A sprint in the Canopy project management app defaults to the status 'future' and a velocity of 0, and its completion time is optional. Creating one needs only a project ID and a name of 1 to 100 characters; a goal, start date and end date may be left out. The Canopy build plan in Anthropic's archived `riv2025-long-horizon-coding-agent-demo` repository puts those inputs in the Zod object `CreateSprintSchema` and the defaults in `SprintSchema`:

```typescript
export const SprintSchema = CreateSprintSchema.extend({
  id: z.string().uuid(),
  status: SprintStatus.default('future'),
  completedAt: z.string().datetime().optional(),
  velocity: z.number().default(0),
}).merge(TimestampFields);
```